**Q: We run Claude Code self-hosted runners on Kubernetes with `terminationGracePeriodSeconds` at 90. Adding `--defer-shutdown-max-min 10` shouldn't change that, right?**

It does change it. The stop timeout, meaning how long the host waits after `SIGTERM` before killing the runner, must cover three things added together: the `n` deferral minutes, the post-release grace and the drain. At defaults the grace is 75 seconds and the drain takes up to 80, so allow `n` minutes plus 155 seconds. For ten minutes, that's 755 seconds:

```yaml
terminationGracePeriodSeconds: 755
```

In Docker Compose the equivalent setting is `stop_grace_period`. The runner prints the sum at startup, after `Size the stop timeout to at least`, so use at least that number. The flag requires Claude Code v2.1.238 or later; self-hosted environments are in public beta on Team and Enterprise plans.